**Recoloring a game character**

Dmitri is making an indie platformer and wants a build step that sends his hero's sprite to Claude Opus 5.6 and receives a blue-armored variant, plus a few new enemy pictures in the same style. No image file ever comes back.

Claude is an image understanding model only. Through the Claude API's Messages API, Claude Opus 5.6 and the other Claude models interpret and analyze images, but generating, producing, editing, manipulating, or creating them is beyond what they do. The recolor and the new enemies have to come from his art tools.

Analysis can still help his pipeline. Dmitri sends two sprites in one request as `image` content blocks, introduces them with the text labels `Image 1:` and `Image 2:`, and asks how their palettes and outlines differ. He uses the written comparison as notes for his artist.